`https://api.githubcopilot.com/mcp/` is the GitHub MCP server URL that an agent definition holds in Claude Managed Agents (beta), and the definition holds no authentication token next to it. The GitHub token used to clone a repository and push to it arrives later, when the session is created, as `authorization_token` on the `github_repository` resource. API responses never echo that value back.

```python
# Python: the agent definition, URL only
mcp_servers=[
    {
        "type": "url",
        "name": "github",
        "url": "https://api.githubcopilot.com/mcp/",
    },
]
```